Before sending diagnostics from his weather-data Model Context Protocol (MCP) server, Oleg flattens every error object into one long string, and the client then has to pick that string apart again. He assumed log content had to be text.

It does not. In MCP's `notifications/message` log notification, the `data` field is typed `unknown`, and any JSON serializable value is allowed. A plain string message works, and so does an object with nested structure. Oleg can drop the flattening step and send the object itself:

```json
{
  "level": "error",
  "data": {
    "error": "Connection failed",
    "details": { "host": "localhost", "port": 5432 }
  }
}
```

On the receiving side, his client cannot assume `data` is a string. The `notifications/message` notification is deprecated as of MCP protocol version 2026-07-28, staying in the specification for at least twelve months.